# Pairing Session: Hardening a Managed Agents Event Loop in C#

Two developers look at a client for Claude Managed Agents (beta) that works in a demo.

**Dana:** My loop is an `await foreach` over `stream.Enumerate()` with a `switch`. What changes for production?

**Ravi:** That loop answers a single call at a time. If a tool is slow or a person takes a while to approve, nothing is reading the stream. Give those their own tasks.

**Dana:** Reconnecting comes next?

**Ravi:** Persistence comes first. The function that runs custom tools should record the call's ID before starting and the output before sending, somewhere that survives the client. If a recorded call turns up again, resend its output, or send an error result stating that the outcome is unknown.

**Dana:** After I open the new stream, do I need a second parser for the history?

**Ravi:** No. History items carry the same `.Value` types as streamed events:

```csharp
var events = client.Beta.Sessions.Events;
HashSet<string> closed = [];
await foreach (var item in (await events.List(session.ID)).Paginate())
{
    if (item.Value is BetaManagedAgentsUserCustomToolResultEvent result)
        closed.Add(result.CustomToolUseID);
}
```

That sketch still lacks one filter. During the history pass, events with no `ProcessedAt` are ignored, and they are not marked as handled.

**Dana:** Can I answer calls as I page through?

**Ravi:** Judge from the whole history. A custom tool call's result can even arrive before the call itself. If the session is still active, answer the calls that remain waiting once you have seen everything.

**Dana:** And then?

**Ravi:** Go back to the new stream and drop any event whose ID you have already handled.